While reviewing a junior colleague's pull request at a design agency, Tomasz notices that it lists Claude Tag Bundles through Terraform without naming any experimental feature flag. He wonders whether the request will go out missing a header value that it needs.

Nothing has to be added for that flag. The `anthropic_beta_claude_tag_bundles` data source, part of the Anthropic Terraform provider (in public beta), always sends `experimental-claude-tag-2026-10-21` in the `anthropic-beta` header.

If the colleague later needs more values in that header, the data source has an optional `betas` argument, typed List of String. Its values are additions. The header then carries three sets: the always-sent `experimental-claude-tag-2026-10-21`, the values in the provider's own `betas`, and the values in the data source's `betas`. Setting the argument does not replace the other two, so Tomasz's colleague has no need to repeat them there.